After a user approves a plan in Claude Code's screen reader mode, the screen reader needs a moment to announce the new permission mode. Claude Code makes room for that announcement by pausing screen updates. The length of the pause is given in milliseconds, and on Claude Code v2.1.288 or later it is controlled by the `CLAUDE_AX_ANNOUNCEMENT_HOLD_MS` environment variable.